A brand designer at a small brewery reviews the tasting-notes card that a colleague built for their MCP server. In chat it appears unstyled and in the wrong typeface, even though the HTML links to the company stylesheet and a hosted web font.

Both links are blocked. An MCP app widget runs in an iframe with a restrictive Content-Security-Policy, and the `build-mcp-app` skill in the mcp-server-dev plugin (anthropics/claude-plugins-official) lists the two cases separately. External CSS doesn't load because of the `style-src` restriction, and the fix is to inline the styles in a `<style>` tag. External fonts don't load because of the `font-src` restriction, and the fix is to use system fonts. The colleague copies the needed rules into a `<style>` tag in the widget's HTML and replaces the hosted typeface with a system font:

```css
font: 14px system-ui
```